Halfway through restructuring a grant application, the agent in a nonprofit's fundraising tool stops producing text. The developer had capped the job at $2 and finds that the final cost sits slightly above that figure, so he suspects both a crash and a broken limit.

Both observations match how session budgets work in Claude Managed Agents (beta). A budget is a ceiling on a session's list cost, meaning its consumption priced at public list rates. On reaching the cap, the session pauses and goes idle with the stop reason `budget_reached`. The tool can check for that value and tell the user that the allowance is used up.

The small overage comes from timing. The platform enforces the cap between model requests, so the request that crosses it completes first. With an `amount` of `"200"` (cents, so $2), the final list cost can land a fraction past $2.